A data engineer at an agricultural cooperative has a Google Cloud service account key and a plain username and password for another system. She wants to know whether both kinds of login can be given to Claude Tag along with their secrets.

`BetaClaudeTagBundleCredentialAuthParam` answers this. It describes how a Claude Tag Bundle credential authenticates, with its secret. A Bundle holds credentials that sessions using it rely on. The type is one of four:

```
BetaClaudeTagBundleCredentialBearerAuthParam
BetaClaudeTagBundleCredentialBasicAuthParam
BetaClaudeTagBundleCredentialGCPServiceAccountKeyAuthParam
BetaClaudeTagBundleCredentialOAuth2JWTBearerAuthParam
```

She picks the third for the service account key and the second for the username and password. This set of four is smaller than the 11 types listed for `BetaClaudeTagBundleCredentialAuth`, so she works from the four names above when she supplies a secret.